**Agent (Claude Agent SDK term)**

"Agent," as the Claude Agent SDK uses the word, names an application that completes a task. It does this in two ways that work together: it plans its own steps, and it calls tools. The tools read files, run commands, or edit code. The Agent SDK is the Python and TypeScript library for building such applications on Claude Code's tools and agent loop.